A contract clause that opens with "- The parties agree..." shows up as a formula error in Google Sheets if it is written to a cell unescaped, because Sheets tries to parse the leading hyphen as a formula. The same happens with verbatim quotes starting with `=`, `+` or `@`. A single quote (`'`) placed in front prevents it. The tabular-review skill in Anthropic's claude-for-legal repository requires this prefix in its Google Sheets output spec, under the name formula escaping.